An organization's API key can be changed in two respects through the Claude API's beta Update API Key call (`POST /v1/organizations/api_keys/{api_key_id}`): what the key is called and what state it is in. Those map to the JSON body fields `name` and `status`, the only body parameters the endpoint has. Because both are optional and nullable, a caller sends just the one it needs, or both together:

```json
{"name": "Developer Key", "status": "active"}
```